**Q: First time doing IAM here. What do I grant so one job manages webhooks on Claude Platform on AWS and another only swaps out their signing secrets?**

Webhooks have six AWS IAM actions in the `aws-external-anthropic` namespace, so the split is simple. The secret job needs `RotateWebhookSecret`, which authorizes `POST /v1/webhooks/{id}/regenerate_signing_secret`. The management job picks from the other five:

| Action | Route |
| --- | --- |
| `ListWebhooks` | `GET /v1/webhooks` |
| `GetWebhook` | `GET /v1/webhooks/{id}` |
| `CreateWebhook` | `POST /v1/webhooks` |
| `UpdateWebhook` | `POST /v1/webhooks/{id}` |
| `DeleteWebhook` | `DELETE /v1/webhooks/{id}` |

Both jobs will generate CloudTrail Management events, since that is the event type for all webhook routes, reads included.